Reviewing proxy logs, Fatima spots values like `sub_a3f1c8e2b0d49f7e` next to each incoming event and asks whether someone who read them could cancel a subscription.

They could not. In the MCP Events Extension (SEP-3415, 2026-10-05), the server computes a deterministic `id` over the webhook subscription key `(principal, delivery.url, name, arguments)`, for example a truncated SHA-256 of the key's canonical serialization. It returns the `id` in the `events/subscribe` response and sends it on every delivery:

```
X-MCP-Subscription-Id: sub_a3f1c8e2b0d49f7e
```

The value is a routing handle and not a capability. A receiver uses it to route deliveries and select the right signing secret. It MAY be logged, no method accepts it as input, and knowing another tenant's `id` authorizes nothing. Fatima can leave it in the logs.